**Decision Guide: Planning Around MCP Interceptor Deployment Models**

An interceptor is a primitive proposed by the Model Context Protocol (MCP) Interceptors Working Group. It either validates a context operation with a pass/fail decision or mutates the context payload. The points below match common needs to the goals in the group's charter of 2026-04-21. All of them are success criteria, which means targets and not finished products.

**A platform team wants to apply interceptors to many MCP servers and leave their code alone.** The matching goal is the common interceptor sidecar runtime. Its stated purpose is to let platform teams deploy interceptors with no modification to individual MCP servers. The charter gave this runtime the status Ideating, with no target date and a champion still TBD, so a plan cannot rest on a delivery date.

**A developer wants to call an interceptor directly and check what it does.** The relevant deliverable is CLI tooling for interceptor invocation and testing. The CLI client stood at Ideating as well.

**An architect has not yet chosen where interceptors should run.** Three deployment models are named: in-process, sidecar and remote service. The group treats demonstrated interoperability across these models as one of the conditions for calling its work successful, so none of the three is left out of the goal.

**A team needs general-purpose proxy infrastructure.** That need falls outside the group's work. Middleware or proxy infrastructure beyond what the MCP protocol requires is out of scope, even though a sidecar runtime for interceptors is in scope.